**Launching an MCP server from C# and talking to it over stdio**

When a C# program has to start a Model Context Protocol (MCP) server itself and exchange messages with it through standard input and output, it needs a transport object and a client object. The MCP example client describes the server with a name, a launch command and that command's arguments, wrapping them in a `StdioClientTransport`. It awaits `McpClient.CreateAsync` with that transport and declares the result with `await using`. Both types are used after importing `ModelContextProtocol.Client`.

```csharp
// command and arguments: the program and arguments that run the server
var clientTransport = new StdioClientTransport(new() { Name = "Demo Server", Command = command, Arguments = arguments });
await using var mcpClient = await McpClient.CreateAsync(clientTransport);
```